`POST /v1/organizations/rbac_groups/{rbac_group_id}` is the Admin API endpoint that updates a Claude Enterprise group, and `name` is the only field it can change. It requires an Enterprise Admin API key with the `write:rbac_groups` scope. Groups provisioned by an identity provider (`source_type: "scim"`) cannot be renamed and return 400. The Python SDK method is `client.beta.organization.rbac_groups.update`:

```python
client = anthropic.Anthropic()

group = client.beta.organization.rbac_groups.update(
    "rbac_group_01UvWxYzAbCdEfGhIjKlMn", name="Platform Engineering"
)

print(f"name: {group.name}")
```